Claims that internally developed products or features were derived from a counterparty's confidential information could arise when an NDA lacks one particular exclusion. That exclusion covers information a party develops independently, without referring to or using what the disclosing party shared in confidence. Treating it as mandatory, and proposing an edit that adds the standard independent development carveout wherever it is absent, is the position of `triage-nda`, the NDA screening skill in the Legal plugin of Anthropic's knowledge-work-plugins repository. The skill says that qualified legal professionals should review its analysis before it is relied upon.